**Q: My report needs "Page 2 of 9" style text at the bottom of its pages and a short label at the top. How do I build that with the `docx` library?**

Headers and footers are set per document section, through `headers` and `footers` properties that hold a `default` entry built with `new Header` or `new Footer`. For the page count, use text runs whose `children` contain `PageNumber.CURRENT` and `PageNumber.TOTAL_PAGES`. This version comes from the `docx-js.md` tutorial in the resume-generator demo of anthropics/claude-agent-sdk-demos:

```javascript
headers: {
  default: new Header({ children: [new Paragraph({
    alignment: AlignmentType.RIGHT,
    children: [new TextRun("Header Text")]
  })] })
},
footers: {
  default: new Footer({ children: [new Paragraph({
    alignment: AlignmentType.CENTER,
    children: [new TextRun("Page "), new TextRun({ children: [PageNumber.CURRENT] }), new TextRun(" of "), new TextRun({ children: [PageNumber.TOTAL_PAGES] })]
  })] })
},
```

Both properties go in an object of the Document's `sections` array, next to `properties` and `children`.